Choosing where a Pinecone index is deployed, meaning its cloud provider and region, is a step that comes before index creation in the Claude Cookbook's Python tutorial on Claude RAG (retrieval-augmented generation) agents with LangChain v1, dated March 14, 2024. That tutorial picks AWS in us-west-2. With pinecone-client 3.1.0, both values go into a `ServerlessSpec` object, which the client `pc` receives when it creates the index for 1024-dimension Voyage AI `voyage-2` embeddings:

```python
from pinecone import ServerlessSpec

spec = ServerlessSpec(cloud="aws", region="us-west-2")
pc.create_index(
    index_name,
    dimension=len(vec[0]),  # vec holds one sample embedding
    metric="dotproduct",
    spec=spec,
)
```